**Getting it right matters more than getting it soon**

Before proposing an expansion into a new region, Elena has to work through market reports, competing scenarios and a long chain of assumptions. She does this analysis rarely, and a shallow answer would waste weeks of her team's effort. Asked whether she prefers a cheap, quick reply or the best-reasoned one, she picks the best-reasoned one without hesitation.

That answer points to Claude Opus. Opus is the model to choose when intelligence is the top priority and complex tasks require strong reasoning capabilities. Selecting it means choosing quality over speed and cost: Elena pays more and waits longer for the extra intelligence.

Different priorities would lead elsewhere among Claude's three model families. Claude Haiku is the choice when speed matters most, and Claude Sonnet is the choice when a balance of intelligence, speed and cost is needed.